**Q: Notes on one topic are scattered over many Notion pages. Which Notion Memory skill pulls them together, and where does the result go?**

Use notion-research-documentation, a skill included in the Notion Memory plugin on the Claude marketplace. As the plugin's listing describes it, the skill works in three parts: it searches across your Notion workspace, it synthesizes findings from multiple pages, and it creates comprehensive research documentation. That documentation is saved as new Notion pages, so the result ends up in Notion as well. The skill is one of the four that the listing calls the official Anthropic Notion skills, bundled alongside the plugin's own notion-memory skill.